**Q: What do modeling-heavy teams say they use Claude for Excel for?**

Two customers quoted in Anthropic's Claude for Microsoft 365 announcement addressed this. One, speaking about its investment professionals, said: “Analysts are using it to build and update coverage models, separate signal from noise, and pressure-test their work”. Another said Claude in Excel allows their teams “to build an initial version of complex models faster,” which lets them focus on refining the model, pressure testing inputs and assumptions, and exploring more scenarios and trade-offs. That second customer added that this helps them have richer and deeper discussions with clients earlier. Both accounts are the customers' own claims.